Sign in with Claude (beta) needs more configuration once the OAuth app exists in the Claude Console and the terms are accepted. The developer adds the app's redirect URIs and sets up client authentication. The following step happens in the developer's own product: a sign-in button goes on the app's login page. Testing comes after these steps.